# Briefing: What a TRES Third-Party Address Export Depends On

**Subject.** `tres-export-3rd-party-contacts` is a skill in `tres-finance-plugin`, which is kept in the `anthropics/claude-plugins-community` repository on GitHub. According to its README, this is the official TRES Finance plugin for Claude Code, and it covers blockchain accounting workflows, ledger management and transaction analysis.

**A request that fits.** The skill is meant for extracting new third-party addresses from transaction data. Exporting, listing or identifying counterparties or external addresses qualifies, and so do finding unknown addresses, preparing a contacts import file and building an address book from transaction history. Looking at existing contacts or searching the address book should not trigger it.

**A working connection.** The skill reaches TRES through the MCP server named user-tres-finance, and that server's `execute` tool carries every GraphQL call. Authentication is the first step: the skill directs Claude to call `get_viewer` with no arguments. The call serves two purposes, confirming that the session is active and supplying the organization name.

**A pinned Python library.** The XLSX workbook is built in Python with `openpyxl==3.1.5`. When the library is missing, the skill's instruction to Claude is to stop and display this message:

> "openpyxl is not installed. Please run: `python3 -m venv .venv && .venv/bin/pip install openpyxl==3.1.5`"

The message asks the user to run the command, which creates a virtual environment named `.venv` and installs version 3.1.5 into it.